A lawyer has just been hired as the first in-house counsel for a product team. She wants an assistant that judges launches the way her new company does, but it knows nothing about the company yet. The `product-legal` plugin in Anthropic's GitHub repository anthropics/claude-for-legal has a skill for this starting point, called `cold-start-interview`. It connects to her launch tracker, reads past launch reviews and learns the company's risk calibration, meaning the pattern of what blocks a launch there and what goes through. The skill is meant for three occasions: a fresh install, onboarding product counsel, and a plugin config that still has placeholders. Her case covers the first two. She starts it with:

```
/product-legal:cold-start-interview
```